The skill-development skill, part of the plugin-dev plugin in the GitHub repository anthropics/claude-plugins-official, lays out an eight-step workflow for creating a skill for a Claude Code plugin. A skill is a self-contained package, built around a required SKILL.md file, that gives Claude specialized knowledge, workflows or tools. The steps run in this order:

1. Understand use cases
2. Plan resources
3. Create structure
4. Write SKILL.md
5. Add resources
6. Validate
7. Test
8. Iterate